A credit officer reading a borrower's projections wants to know the first thing to test on the sheet that shows what the company owns and owes. In the 3-statement-model skill, part of the model-builder plugin in Anthropic's anthropics/financial-services repository, the primary Balance Sheet check is that Assets = Liabilities + Equity, and it must hold for every period. Claude runs further checks on the same sheet after populating the template. The cash balance must match ending cash on the Cash Flow Statement. Working capital accounts must tie to their supporting schedules, and debt balances must tie to the debt schedule, in each case only if applicable to the template. All items must also carry appropriate signs, with assets positive and most liabilities positive.